A developer at a travel agency is connecting the company's customer service system to its booking software, and she wants to know how the permission names are built before she requests any of them.

The Zoom plugin for Claude, kept in the `anthropics/knowledge-work-plugins` repository, includes a lookup file at `partner-built/zoom-plugin/skills/oauth/references/granular-scopes.md`. It pairs each Zoom API endpoint with its granular OAuth scope, the permission string an app requests for that call. For Zoom Contact Center's Inboxes, Logs, Messaging, Notes, Operating Hours and Queues endpoints, the usual form is:

```
contact_center:<action>:<resource>:admin
```

The action is `read`, `write`, `update` or `delete`, and in one case `patch`. Creating an inbox, for instance, maps to `contact_center:write:inbox:admin`. She can find each endpoint her app calls in the tables and copy the scope beside it, since a few entries depart from the usual form.